A solo developer of a habit-tracking app has a shell script that waits for an agent to edit files, then makes a branch, commits and pushes. The script breaks often, and she would rather the agent handle those steps.

With the GitHub MCP server, a Claude Managed Agents agent can create branches, commit changes and push them itself. MCP servers supply tools to an agent; this one is declared on the agent at `https://api.githubcopilot.com/mcp/`, and the session mounts the repository. She then asks in ordinary language through a `user.message` event, here in Python:

```python
client.beta.sessions.events.send(
    session.id,
    events=[
        {
            "type": "user.message",
            "content": [
                {
                    "type": "text",
                    "text": "Fix the type error in src/utils.ts, commit it to a new branch, and push it.",
                },
            ],
        },
    ],
)
```

GitHub access is in beta (`managed-agents-2026-04-01`). The repository needs an `authorization_token`, because `git push` fails without one.